**Why the link came back `undefined` when listing pages**

Dan maintains an internal portal for a design studio. His TypeScript Agent SDK handler reads `out.url` from every `Artifact` tool result, which worked until a colleague asked the agent to show the pages published so far and the portal printed `undefined`.

`ArtifactOutput` is a union of two shapes. Publishing yields a single `url` and `path`; the list action yields an `artifacts` array in their place. Each row has a `title` and a `url`, and may also have `updatedAt` and `lastViewedAt`. When more artifacts exist than the requested limit, `truncated` is set.

```typescript
function render(out: ArtifactOutput) {
  if ("artifacts" in out) {
    for (const a of out.artifacts) {
      console.log(a.title, a.url, a.updatedAt, a.lastViewedAt);
    }
    if (out.truncated) console.log("More exist than shown.");
  } else {
    console.log(out.url, out.path);
  }
}
```

Checking for the `artifacts` key tells Dan's code which action produced the result.